**Docusign plugin: workflow tools**

The Docusign plugin for Claude includes four workflow tools, which are the last four entries among the 24 tools on its Claude marketplace page:

- `getWorkflowsList`
- `getWorkflowTriggerRequirements`
- `triggerWorkflow`
- `getWorkflowInstancesList`

Three of the names begin with `get`, while `triggerWorkflow` is the only one of the four that starts with a different verb.